# Review Notes on a Draft MCP Deprecation Proposal

A contributor drafts a proposal to deprecate an Active feature of the Model Context Protocol (MCP), citing SEP-2596, the Final Process SEP on feature lifecycle and deprecation created 2026-04-17. These comments check three claims in the draft against what SEP-2596 decided.

**Draft:** "Project telemetry shows negligible adoption."

*Comment:* Negligible adoption is an accepted ground for deprecation, but MCP had no shared telemetry when SEP-2596 was written. Until such a source exists, the evidence for this criterion is attestation from SDK maintainers, so cite that.

**Draft:** "The feature is young, so a shorter window applies."

*Comment:* SEP-2596 has no maturity levels; its twelve-month floor covers every Active feature alike. Shorter windows for less mature features come from the Kubernetes deprecation policy, with its alpha, beta and GA tiers. SEP-2596 observed that tiers of that kind would have let MCP reverse JSON-RPC batching without a year of deprecation, and still postponed any Experimental tier, with a shorter or zero window, to a later SEP.

**Draft:** "SEP-2596 settles all the mechanics."

*Comment:* It left four matters open: the period for which Tier 1 SDKs (from SEP-1730, the SDK tiering system) must support a specification revision, a telemetry source for the adoption criterion, feature maturity tiers, and a deprecation signal on the wire. Because a Final SEP is a historical record of the accepted design, confirm against the current specification and its changelog whether any of these has since been resolved.